**Seven rows back when twenty were requested**

Receiving 7 plugins from `GET /v1/organizations/plugins` with a `limit` of 20 does not show that the list is finished, and neither does receiving zero. In the Plugins API for Claude Enterprise, more pages remain for as long as the response carries a non-null `next_page`. Copy that string exactly into the `page` parameter of the following request. It is an opaque cursor, which means a client must not read meaning into it, alter it, or build one itself.